**Allowlist or denylist for computer-use approvals?**

Allowlist, if you want to fail closed. With the beta computer toolset in the Python and TypeScript SDKs, a `confirm` callable that prompts only for named tools waves through everything it doesn't name, future tools included. Invert it: approve automatically just the four tools that have no effect on the desktop (`screenshot`, `zoom`, `cursor_position`, and `wait`), and send every other call to a person. In this TypeScript version, `askUser` is your own prompt function:

```typescript
import type { BetaComputerConfirmContext } from "@anthropic-ai/sdk/helpers/beta/toolsets";

const NO_EFFECT = new Set(["screenshot", "zoom", "cursor_position", "wait"]);

async function confirm(ctx: BetaComputerConfirmContext): Promise<boolean> {
  if (NO_EFFECT.has(ctx.member)) {
    return true;
  }
  return askUser(`Allow the "${ctx.member}" tool?`);
}
```